An appointment confirmation is ready to go to a client, but the student preparing it notices a bracketed line in the text and wonders whether the client is meant to see it. The line reads:

```
[AI-ASSISTED DRAFT — requires student analysis and attorney review]
```

This is the baseline label that the Claude for Law School Clinics plugin applies to every output, whether a letter, a memo, an intake summary or a first draft. It exists for the clinic's reviewers: it tells the student and the supervising attorney that the text still needs analysis and review. It is a review label and not part of the client-facing content. The student should therefore strip it from the letter before anything goes out to the client.